The channel session in Claude Tag is the single long-lived session that Claude works from at a Slack channel's top level, outside any thread. After a configuration change, such as changing where a bundle of access applies, Claude replaces that session on the next channel message. Top-level replies pick up the change from then on.